**Thinking tokens and Claude API limits**

Thinking tokens are the tokens that Claude generates while it reasons during extended thinking. They count towards three limits: the request's `max_tokens`, the model's context window and the rate limits. Since the reasoning and the final answer share the same `max_tokens` allowance, keep that value generous, and use streaming when the value is very large. The Claude Cookbook's Python examples for Claude Sonnet 5.5 use this setting:

```python
max_tokens=16000
```